**Ready-made instructions for common workflows**

Certain tasks come up often in an application built on Claude, such as formatting a document. For a workflow like that, a developer can craft high-quality instructions ahead of time and offer them from a server as something the user controls. In the Model Context Protocol (MCP), the primitive that holds these pre-built instructions is called a prompt.